**Cost code changed, dashboard didn't**

*A user edited a session's tag yesterday. Our dashboard refreshes from Compliance API remote sessions sorted by `updated_at` and still shows the old value. What should trigger the refresh?*

Watch the Activity Feed for `ccr_session_tags_updated`. An `updated_at` poll of Claude Enterprise remote sessions can miss tag changes, and this activity is how you follow them.

It names only the IDs of the tag keys that changed, with no key text and no values, so read `session.tags` in the session's transcript response for current tags. Moving a session into or out of a project doesn't record the activity. For a session that a chat continues in, the change is recorded as `claude_chat_tags_updated`.